A new workspace administrator at an architecture firm, Tomás, kept finding guidance about Claude Enterprise that seemed to describe two different billing arrangements. Before answering questions from staff, he needed to know which one his firm actually had, and nobody could locate the original contract.

He didn't need the contract. In Claude, he opened Organization settings > Members (claude.ai/admin-settings/members) and looked at the seat types. Seeing "Standard" and "Premium" seats there means the organization is on an older seat-based Enterprise plan, the kind with per-seat usage limits, rather than the current usage-based Enterprise model. Had he seen "Chat" and "Chat + Claude Code" seats instead, that would have pointed to a different arrangement: an existing usage-based plan with two seat types. Tomás saw Standard and Premium, which also told him that this billing model ends at the firm's next contract renewal.